# How to prepare a self-hosted Claude Managed Agents deployment for a database restore

A restore reverses the pauses made after the backup. These preparations keep work from starting and record which agents to pause again.

**1. Disable automated sync.** A deployment tool such as Argo CD can revert your changes and restart the components that you stop. Turn its automated sync off. It stays off until everything is running again and the tool's source matches what you deployed.

**2. Stop whatever starts work.** That means your own workers, the applications that call the server, and the component that launches sandboxes:

| Platform | Action |
|---|---|
| Docker Compose | Stop the `sandbox` service. |
| Kubernetes | Scale each `cma-dispatcher` Deployment to 0. |

Scaling down on Kubernetes leaves pods running, so stop each sandbox that you suspect.

**3. Record the paused agents.** As an administrator, call this endpoint on your server and read all of its pages:

```
GET /v1/agents?include_archived=true
```

Write down every agent with a `status.type` of `pausing` or `paused`. If no server is running, start the new release's servers, and nothing else, to read the list. If they can't start, the list has to wait until after the restore. Kubernetes deployments read it a second time, immediately before the servers are stopped.

**4. Revoke urgent credentials.** Unfinished turns can resume the moment the servers start, before you have paused anything again, and their model and MCP calls resume with them. If an agent must not use a vault credential even for a few minutes, revoke that credential at the service that issued it before you restore.